**Deciding that a session's workflow work is finished**

The end of one dynamic workflow run does not finish the job in Claude Managed Agents (beta). The agent still has to read the server's ending notice for that run and take a turn, during which it may launch a further run. A client therefore needs two things at once: no run still open, checked afresh, and a sign that the notice has been read. That sign is the first `session.status_idle` whose `stop_reason` is `end_turn`, which the session does not emit before the agent has read the notice.